Specialist agents grounded in the work, industry and business they serve are the best agents, and the time of generic, one-size-fits-all AI agents has ended, in the view of one Zendesk executive. The same executive credited Zendesk's Claude-powered custom agents with taking on more complex work, earning trust and driving more measurable impact for customers. Those claims come from Shashi Upadhyay, Zendesk's President of Product, Engineering and AI.